**I assumed I need a try/except around `execute` in the commerce-agents reference executor, since a tool that fails or gets refused will throw. Is that right?**

No. In the reference executor of the anthropics/commerce-agents repository, `execute` never raises an exception. Both bad outcomes arrive as results instead. When a tool fails, the executor returns an error result. When a gate (one of the checks that guard calls such as cart writes) holds the call, the executor returns a normal result that names the gate. So a refusal is not treated as an error at all, and the place to tell a failure from a held call is the returned result.